A state machine that only allows "healthy, then failed, then healthy" will reject legitimate input from encryption key webhooks on the Claude API. Organization webhooks (beta) can miss either of the two events for a customer-managed encryption key, so strict alternation isn't guaranteed. Your endpoint might see a recovery for a key it never heard had failed, which is `external_key.recovered` arriving alone. It might also see a second failure with nothing between, which is `external_key.failed` twice in a row.